Can a team add new test conversations between its pre-fix and post-fix eval runs when validating preserved-thinking changes on the Claude API? It cannot. The baseline score, the unfixed run with `drop_block`, and the fixed run with `drop_block` all have to come from identical inputs. Here `drop_block` means the API drops `thinking` blocks invalidated by history edits, on models such as Claude Fable 5.1. The three-arm protocol states the requirement as one frozen set of inputs across Arms 1, 2 and 3.